Whose login should a night-shift agent use? A hotel group asks this about an agent on Claude Managed Agents that assigns housekeeping tasks across all rooms. For now it borrows the front-desk manager's account, although the work isn't done on her behalf.

The deciding question is whether the agent acts for one particular person. The housekeeping agent doesn't, so a workload authorization grant (WAG) fits: the agent calls the task system's OAuth-protected MCP server under its own identity, much like an agent that triages all new support tickets. WAG is in beta on the Claude API, available by request, and needs an MCP server that supports it.

The answer flips if the group later builds an assistant that reads the manager's own email. That agent acts for a specific user, so her token belongs in a vault instead.